# Worked example: running cma-dispatcher through a move from v1alpha1 to v1beta1

A team runs `cma-dispatcher` for one CMA environment on a cluster that serves the Kubernetes Agent Sandbox resources `sandboxes` and `sandboxtemplates` at `v1alpha1` only. The claim path, which creates a SandboxClaim naming `spec.warmPoolRef`, exists on `v1beta1` alone, so they use the direct path:

```sh
cma-dispatcher serve -claim-mode direct -api-version auto
```

**Before the upgrade.** At start, `auto` finds both resources at `v1alpha1` and takes it. For each session the dispatcher creates a running Sandbox from the template, with no warm pool and with `shutdownPolicy: Retain`. Its fetch container reads a fresh nonce Secret owned by that Sandbox. The Sandbox holds the `anthropic.com/session-id` and handoff annotations itself and acts as the session handle. Suspending sets `spec.replicas` to `0`, and resuming sets it to `1`.

**The upgrade.** The cluster begins serving both resources at `v1beta1` and stops serving `v1alpha1`. The running dispatcher does not adapt, because it asked about versions once, when it started. The team has to restart it.

**After the restart.** Now `auto` selects `v1beta1`, and suspension uses `spec.operatingMode` with the values `Suspended` and `Running`. Had the cluster served the two resources at neither version, the dispatcher would not have started at all.

**Checking the schema.** The direct-path preflight checks include a dry-run create of the Sandbox the dispatcher would build from the template, nonce Secret reference included. That create has to pass, and the schema the cluster serves may not drop any field.